OpenID Connect Core 1.0 governs the flow and the ID token for signing in with Claude (a Beta Service), while OpenID Connect Discovery 1.0 governs the discovery document. Two exceptions are known. First, ID tokens are signed with ES256 by default, whereas OpenID Connect defaults to RS256. Second, an app has no way to require a new sign-in. Pushed authorization requests, defined in RFC 9126, are optional.